**One Endpoint, Three Platforms: Comparing List Workspaces Requests**

List Workspaces, a beta organization API endpoint, can be called on the Claude API directly, on Claude Platform on AWS, and on Google Cloud (Anthropic managed). All three URLs end in `/v1/organizations/workspaces`. The host and the authentication method differ.

**Claude API.** The request goes to `api.anthropic.com` with the API key as a bearer token:

```bash
curl https://api.anthropic.com/v1/organizations/workspaces \
    -H 'anthropic-version: 2026-10-21' \
    -H "Authorization: Bearer $ANTHROPIC_API_KEY"
```

**Claude Platform on AWS.** The host includes the AWS region, and curl signs the request with SigV4 using AWS credentials. A session token header and an `anthropic-workspace-id` header accompany it:

```bash
curl https://aws-external-anthropic.$AWS_REGION.api.aws/v1/organizations/workspaces \
    -H 'anthropic-version: 2026-10-21' \
    --aws-sigv4 "aws:amz:$AWS_REGION:aws-external-anthropic" \
    --user "$AWS_ACCESS_KEY_ID:$AWS_SECRET_ACCESS_KEY" \
    -H "x-amz-security-token: $AWS_SESSION_TOKEN" \
    -H "anthropic-workspace-id: $ANTHROPIC_AWS_WORKSPACE_ID"
```

**Google Cloud, Anthropic managed.** The URL carries the project and the `global` location, and the bearer token comes from `gcloud`:

```bash
curl https://claude.googleapis.com/v1/projects/$ANTHROPIC_GOOGLE_CLOUD_PROJECT/locations/global/claudeOrganization/invoke/v1/organizations/workspaces \
    -H 'anthropic-version: 2026-10-21' \
    -H "Authorization: Bearer $(gcloud auth application-default print-access-token)"
```

Each request sends `anthropic-version: 2026-10-21`. That header is an optional string, and it is one of two optional headers that the endpoint lists. The other is `anthropic-beta`, an array of AnthropicBeta values, which none of these three calls sends.

When porting a script between platforms, replace the base URL and the credentials together. The Claude API and Google Cloud calls both use an `Authorization: Bearer` header but fill it from different places, while the AWS call replaces it with a signature.